Ben has inherited an internal reporting tool and has used Claude Code on it for a couple of weeks. He would now like a standing description of the project that Claude picks up each session, but he does not want to write one from a blank page.

Claude Code can produce it for him. The standing description is the CLAUDE.md file, a Markdown file in the project root that Claude Code reads automatically whenever a session starts. To have Claude generate one, Ben opens Claude Code in the project and runs:

```
/init
```

Claude writes a CLAUDE.md for the project. Ben then reads the result and edits it, removing any line he would not bother telling a new teammate.